The cost spreadsheet at a subtitle-translation service has one flat input rate and one flat output rate per model, and it ignores discounts altogether. Its developer sends bulk jobs through the Batch API and reuses a long style guide through prompt caching, so the forecast leaves out both.

The complete figures are on the Claude Platform Pricing page, which holds the full price list for Claude models, including batch discounts and prompt caching rates:

https://platform.claude.com/docs/en/about-claude/pricing

For Claude Sonnet 5, per million tokens (MTok), input costs $2 and output $10. A 5-minute cache write costs $2.50, a 1-hour cache write $4, and a cache read $0.20. Batch API requests get 50% off input and output.

Cache read rates differ by model: 10% of the base input price on Claude Sonnet 5, but 5% on Claude Sonnet 5.6. The spreadsheet therefore needs a separate row from the Pricing page for each model.